**Q: I came across something called the IDMP Plugin while browsing Claude plugins. What is it for?**

The IDMP Plugin is a plugin for TDengine IDMP, listed in the Claude plugin marketplace at claude.com/marketplace/plugins/idmp-plugin. Its listing describes it as a "TDengine IDMP plugin with packaged skills for discovery, schema inspection, and safe operational workflows." Those three purposes are carried out through skills bundled inside the plugin, each aimed at one part of IDMP. For example, idmp-attribute covers attribute definitions and values, idmp-dashboard covers dashboards, and idmp-data covers import and export. The marketplace page has an "Add to Claude" link for adding the plugin.